Measuring lost reasoning on a Claude model with preserved thinking (Claude Haiku 5.5, for example) calls for evidence from the API itself: which `thinking` blocks were dropped, for what reason, and at which turn of which conversation. Replaying a captured conversation with the controls enabled produces that record, and `drop_block_probe.py` is the tool that does it. To confirm that the API is actually comparing blocks against their earlier conversation, a three-request proof is available that returns a non-zero exit code on failure; the option for it is `--self-test`.